Claude Opus 4.6 is a Claude API model whose thinking is off until the request sets the `thinking` parameter. It accepts adaptive thinking, where the model determines when and how much to think, and it also accepts legacy manual extended thinking with `budget_tokens`. The two modes differ for tool use: interleaved thinking, meaning thinking between tool calls, happens on Claude Opus 4.6 only in adaptive mode. A request to `claude-opus-4-6` that needs it sends this setting:

```json
"thinking": {"type": "adaptive"}
```